Noor is building the opening screen of a study-helper app on the Python Claude Agent SDK. Students should see their most recent conversation at the top and older ones below it. She has sketched code that opens each transcript file and sorts the results by date.

`list_sessions()` does that work. Imported from `claude_agent_sdk`, it scans a project's transcript directory and returns metadata for each session (a stored conversation), already sorted newest first. The `directory` argument is the project directory that the conversations used as their `cwd`.

```python
from pathlib import Path
from claude_agent_sdk import list_sessions

DEMO_DIR = str(Path("session_browser_demo").resolve())
sessions = list_sessions(directory=DEMO_DIR)
for s in sessions:
    print(s.session_id[:8], s.summary)
```

Noor renders the entries in the order returned. The function is available from `claude-agent-sdk` v0.1.51 onward.